A customer-success lead at a software company wants a helper that answers her team's recurring questions about account usage. She does not program, and the engineers are booked for the quarter. The usage data lives in ClickHouse Cloud, a fully managed analytical database in which Claude powers the built-in ClickHouse Agents.

According to the product's Claude Marketplace listing, ClickHouse Cloud users can build agents without code. The listing names three things she does: write instructions for the agent, add skills, and connect tools with MCP (Model Context Protocol), the protocol used to link tools to an agent. When the agent is ready, she can share it with her team. That sharing takes place under her ClickHouse Cloud permissions.